**Troubleshooting: a control says "Check manually" in the Claude Enterprise security center**

**Symptom.** In the security center, the Organization settings page where Claude Enterprise compares your configuration with Anthropic's recommendations, a control reads "Check manually."

**Cause.** The setting is managed outside Claude's admin settings, so the security center can't read it. Typical locations are your device management tool or Claude Code managed settings.

**Why such a control is listed at all.** The four control groups (Org, chats, Cowork, and Claude Code) each cover two kinds of settings: those in Organization settings, and those managed through device management or Claude Code managed settings. Each group also has its own count of passed controls.

**Resolution.** Attest to the control instead. Attestation exists for controls that the security center can't check, such as settings in a device management tool or a network proxy. In one place, it lets you record the current state of each control, accept risks, and flag issues. The page then shows who attested and when.

**Statuses you may see nearby.**

- *Not attested* means that a person still needs to confirm the control.
- *Failed* means that the value doesn't match the recommendation. The control explains why it matters and where to change it.
- *Passed* means that the value matches the recommendation.
- *Shown for information* means that the value is reported without being judged.